**`get_page_text`, `find` and the other string members**

`get_page_text`, `find`, `read_page`, `read_console`, `read_network` and `javascript_exec` are the six members (browser actions) that return a string in a driver for the beta SDK browser toolset, available in Python and TypeScript. Claude reads the string itself, or `(empty)` when the string has no characters. Members outside this group, and outside the screenshot, navigation and tab groups, return nothing or one line of text. For those, Claude reads a short confirmation such as `Clicked.`, then the returned line in a text block of its own.